At a recruiting agency, consultants often hold calls with candidates they have just met. The operations lead wants to know when the rule last changed for posting answers from consultants' connected tools in those calls.

The Claude Compliance API logs it. In `GET /v1/compliance/activities`, she should find `ClaudeOrganizationSettingsUpdated` activities and search their `updates` array for the type `claude_meetings_reply_limit_guests`. This update records a change to the Claude Meetings limit on how replies from members' connectors post in meetings with other external guests. Meetings with only members and trusted guests have a separate type, `claude_meetings_reply_limit_members`.

Both `current_value` and `previous_value` are optional and take `"members_choose"`, `"never_post"`, `"require_review"`, `"unspecified"` or null. When `previous_value` is null here, the setting had not been set for the organization, so the default applied.